A regional library consortium asks the maker of a catalog-description tool for a written promise that the new "pay for your own AI usage" flow will work identically for three years. The developer checks what the flow rests on before answering.

It rests on Linked billing, a beta Claude API feature in which customers pay through their own Claude organization. Linked billing apps are built on Claude Platform OAuth, which is a Beta Service, meaning prerelease software. During the beta its endpoints, parameters, and behavior can change, and it might not be suitable for production use. It is provided under the developer's agreement with Anthropic, such as the Commercial Terms of Service, together with the Service Specific Terms.

The platform doesn't support a three-year promise of unchanged behavior here. The developer tells the consortium that the flow is prerelease and that the integration may need updates.